**Q: I'm adding an MCP server to my Claude Managed Agents agent and I assumed the OAuth token goes in the `mcp_servers` entry. Which field is it?**

There isn't one. Each entry in the agent's `mcp_servers` array declares only `type`, `name` and `url`, with no authentication data.

Credentials are kept in vaults, which are separate resources that store secrets. Add the MCP credential to a vault with the SDK method `client.beta.vaults.credentials.create`, then attach the vault to a session through `vault_ids`. The agent says which server to use, and the session brings the credentials for it.

For OAuth, you don't have to write a refresh loop. Anthropic refreshes the tokens automatically, using the refresh token stored with the credential.